`leftArrowOpensAgents` set to `false` disables the Claude Code shortcut in which `←` on an empty prompt backgrounds the session and opens agent view. The setting goes in `~/.claude.json`:

```json
{
  "leftArrowOpensAgents": false
}
```

One exception remains. In a session you attached to from agent view, pressing `←` on an empty prompt still detaches, even with the key off.